**The app never edits history, yet its reasoning is invalidated**

An application may append to its conversation faithfully and still see Claude API `thinking` blocks fail the prefix check, which tests whether earlier history is unchanged. One suspect is the middleware on the path: whatever a gateway, proxy or library alters in transit counts as an edit, and the application's developers have no view of it and no way to repair it. Middleware authors avoid this by leaving the caller's `anthropic-beta` values and `thinking.block_binding` exactly as received, and by handing `input_transformations` back in the response.